**Why a starred Code tab session can disappear, or an old one can linger**

Starring a local Claude Code session in Claude Desktop's Code tab does not protect it from deletion in an organization that has the HIPAA configuration applied. An old session can also stay put, because the app removes nothing while it is closed, offline, or not signed in to the organization as the session's owner. The threshold for this cleanup is inactivity lasting longer than `cleanupPeriodDays`.